A mobile developer watches Claude Code work slowly through a long turn, runs `/fast` to speed it up, and sees no difference in the work under way. She wonders whether the command registered.

It did. Fast mode, the faster configuration for supported models at a higher cost per token, can be toggled while Claude is working, but the timing depends on how the turn began. If the running turn started at standard speed, fast mode takes effect from the next turn. If the turn started in fast mode and she turned it off and then back on, that turn returns to fast mode from its next request.

A model change follows its own timing. If Claude Code also switches her model when she turns fast mode on, it uses the new model from its next request in the running turn.